WSL, short for Windows Subsystem for Linux, can host the `ant` CLI for the Claude API on a Windows computer. Inside WSL, the installation uses the curl command:

```bash
curl -fsSL https://platform.claude.com/install/ant.sh | sh
```

One caution applies afterward. A developer who signs in with `ant` from within WSL should run their code within WSL too, so that the code finds the sign-in.